**Q: I revoked the connect tokens on our archived MCP tunnel. Done with tokens?**

**A:** Not yet. For a compromised Claude Enterprise MCP tunnel, the Owner revokes every token in two lists, **Setup tokens** and **Connect tokens**, because archiving a tunnel revokes none of them. To get back to the tunnel, open the **Tunnels** page, change **Status** to **All**, and open the archived tunnel. Work through both lists one token at a time. Should any revoke fail, let the engineer who runs the tunnel stack know. The whole revoking step is skipped for a tunnel whose banner said "This is a beta tunnel."